# Claude Managed Agents in the Anthropic Go SDK, April to July 2026

The Anthropic Go SDK (anthropic-sdk-go) first supported Claude Managed Agents, abbreviated CMA, in version 1.33.0 on 2026-04-08. Over the following months its Go surface grew in several directions, and the order of those releases tells a developer how new the SDK must be for a given feature.

Memory came early. Version 1.38.0 (2026-04-23) shipped the CMA Memory public beta, and version 1.56.0 (2026-07-02) later added the `agent-memory-2026-07-22` beta header. The date inside that header's name is later than the date of the release that introduced it.

May brought coordination and hosting features. On 2026-05-06, version 1.41.0 added multiagents, outcomes, webhooks and vault validation. Version 1.44.0 followed on 2026-05-19 with self-hosted sandboxes and a set of sandbox helpers in the client. Deployments and environment variable credentials were the contribution of version 1.50.0 on 2026-06-09.

The end of June produced a broad Managed Agents release. Version 1.55.0 (2026-06-30) added five things: event delta streaming, agent overrides, reverse pagination, vault credential injection scoping, and webhook events for agents and for deployments. A program that creates deployments can therefore start from 1.50.0, but one that also handles deployment webhook events needs 1.55.0.

Two July releases concerned sessions. Beginning with version 1.57.0 (2026-07-10), the SDK's tools gated session tool calls on `evaluated_permission`. Version 1.59.0 (2026-07-22) added model effort, initial session events and threads delta streaming. Delta streaming thus arrived in two steps, for events in 1.55.0 and for threads in 1.59.0.